**Q: Custom tool `publish_report` was already allowed, then I interrupted the session. The workflow thread still wants a result, but I don't want to publish anymore. There's nothing to deny. Claude Managed Agents.**

Answer it with an error instead of running it. In Claude Managed Agents (beta), an allowed custom tool call from a dynamic workflow run's thread might still wait on your client after a `user.interrupt`. To cancel it, send the tool's result with `is_error` set to `true`, and put text in `content` that says why, for example:

```text
Not executed: the operator cancelled publishing for this run.
```

Denying is the way to cancel a call that asks for confirmation; for an allowed custom call, the error result does that job. Leaving it unanswered can keep the session `idle` with `requires_action`.